**I already send `mcp-client-2026-11-21`. That should be enough to attach another MCP server ten turns in, right?**

Not by itself. Connecting an MCP server through the Claude API's MCP connector after the conversation has begun takes two beta headers. One is the MCP client header, which can be `mcp-client-2026-09-15` or `mcp-client-2026-11-21`, so you have that half. The other is `inline-tools-2026-09-15`.

With both headers set, define the server's `mcp_toolset` in a `tool_addition` block of a `role: "system"` message that you append to the conversation. Appending matters on models with preserved thinking, where changing `tools` or an earlier message can invalidate the thinking that came after it. Check that your platform supports late MCP connection before you rely on it.